A biotech scientist has prepared a target and chosen where a small protein should bind. She wonders whether her team's 40 GB card can produce candidate shapes, and how long it will take. In binder-gauntlet, the workflow in Anthropic's `anthropics/life-sciences` repository, this is step 1, backbone generation, a GPU step. It takes three inputs: the `target/` folder, the site residues and a length range. The command is the generator's own command line as her `TOOLS.md` gives it, writing into `backbones/<batch>/`. The output is one model per candidate backbone in complex with the target. Typical time is minutes to tens of minutes per batch of 50–200. Memory use sits well inside a 40 GB card at these sizes, meaning candidates of 50–120 residues against a single domain, so her card fits that case.